# Help desk brief: Claude Desktop questions after the October 2026 updates

The first four answers apply to third-party (3P) deployments on v4.29.0 (2026-10-27).

**"The app opens to a different view."** Where `desktopHome` is unset, v4.29.0 set launches after 12:00 PM PT on November 10, 2026 to open Unified Claude. With Cowork on, the current view stays if `chatSessionRetentionDays` is set and `coworkSessionRetentionDays` does not equal it. `chatTabEnabled` and `chatAdvancedFileAnalysisEnabled` stop having any effect where an unset `desktopHome` with Cowork on starts to open Unified Claude.

**"A connector disappeared from my sessions."** An administrator may have added this to its remote `managedMcpServers` entry:

```json
"defaultState": "off"
```

Everyone who had not switched the connector on loses it. The user can turn it on under Connectors in the + menu.

**"GitHub asks each time Claude resolves a review thread."** Entries with `server: "github"` were changed so that `pull_request_review_write` always asks, comment-only reviews included. An allow in `toolPolicy` does not silence it, a block still works, and the call is refused where no prompt can be shown.

**"Nothing starts in Chat, Cowork or Code."** Sessions no longer begin while provider connection settings are missing, invalid or still unfetched from the organization's server, and Claude says so immediately. When the fetched configuration has no usable connection settings, ask the user to choose "Copy report for IT" on the "Configuration sync issue" banner, which directs them to their administrator.

**"`/schedule` is gone from Cowork's slash menu."** Version 3.6556.1 (2026-10-22) removed it. Typing it fills in a scheduling request, matching the Schedule button.